For GDPR/CCPA-compliant data handling in agent-assisted browsing, the Zoom plugin's customer support guide in anthropics/knowledge-work-plugins pairs field masking with two limits on what is kept: no session recording, and session logs set to delete automatically under a retention value of `"24h"`. Masking targets elements with the `.pii-mask` class. These choices appear together in the guide's example Zoom Cobrowse object named `privacySettings`.

```javascript
const privacySettings = {
  piiMask: {
    maskType: "custom_input",
    maskCssSelectors: ".pii-mask"
  },
  sessionRecording: false,  // Don't record sessions
  dataRetention: "24h"      // Auto-delete session logs
};
```